Sofia calls a tool in the MCP Inspector web client, jumps to another tab to read the traffic, then jumps back, dozens of times an hour.

The monitoring sidebar ends that switching. **Tasks**, **Logs**, **Protocol**, **Network** and **Console** form a monitor group. When she pins the group, these tabs leave the tab bar and move into a resizable column on the right, visible while she works in Tools or Resources. Dragging the column's edge sets its width between 480 and 720 pixels. On narrower windows the upper bound shrinks so that the main area keeps at least 768 pixels. The width and the selected monitor tab persist across reloads.

In the sidebar, each panel has a compact filter in its header. Sort, **Refresh**, **Clear** and **Export** move into a **More actions** overflow menu.